Before reusing a long set of rules against bullets, bold text and other Markdown, check which model will receive it. Depending on the model, rules of that strength can strip out structure the answer requires. The caution applies to Claude Fable 5.1, whose formatting is sparing to begin with. You have two options there: drop the strict prompt entirely, or replace it with a shorter formatting rule.